**Onboarding memo: our GitHub integration on Claude Managed Agents**

Welcome to the team. These notes cover what you need before you touch the integration.

Claude Managed Agents is a beta feature that uses the header `managed-agents-2026-04-01`. It is offered in beta on the Claude API, Claude Platform on AWS, and Claude Models on Google Cloud (Anthropic managed). Sessions are stateful resources, and their transcripts persist until someone deletes them. The feature is not eligible for zero data retention (ZDR), with one exception: self-hosted Managed Agents under Legacy ZDR.

We build in a fixed order. The agent comes first and declares the GitHub MCP server, through which pull requests are made. The session comes second, and its `resources` list mounts the repository into the session sandbox.

Two entries in the Python agent definition make up the GitHub declaration, and the name `github` links them:

```python
mcp_servers=[
    {"type": "url", "name": "github", "url": "https://api.githubcopilot.com/mcp/"},
],
tools=[
    {"type": "mcp_toolset", "mcp_server_name": "github"},
],
```

You will find no authentication token there. The agent definition holds the server URL without one.

When you pick a model for a new agent, choose from the models supported for GitHub access:

- Fable: `claude-fable-5-2`, `claude-fable-5-1`, `claude-fable-5`
- Mythos: `claude-mythos-5-2`, `claude-mythos-5-1`, `claude-mythos-5`, `claude-mythos-preview`
- Opus: `claude-opus-5-6`, `claude-opus-5-5`, `claude-opus-5`, `claude-opus-4-8`, `claude-opus-4-7`, `claude-opus-4-6`, `claude-opus-4-5-20251101`
- Sonnet: `claude-sonnet-5-6`, `claude-sonnet-5-5`, `claude-sonnet-5`, `claude-sonnet-4-6`
- Haiku: `claude-haiku-5-5`, `claude-haiku-4-5-20251001`